**Helm reported success on my brand-new GKE Standard cluster, so I figured the config was right. But my Claude Managed Agents sandboxes can't resolve any hostnames. What happened?**

A successful install doesn't prove that the DNS configuration is complete. With the `cma-sandboxes` Helm chart for Claude Managed Agents (beta), the DNS setup of a Google Kubernetes Engine (GKE) cluster determines whether your values file, `cma-values.yaml`, needs a top-level `gke` setting.

New Standard clusters need one by default. Leave it out on the default setup and you get your symptom: the install succeeds, but sandboxes can't resolve hostnames. That default is kube-dns with NodeLocal DNSCache, which needs `gke: {dns: nodeLocalCache, kubeDnsUpstreamIP: <address>}`.

Autopilot clusters need a `gke` setting too, namely `gke: {dns: cloudDns}`.